**What outputs does the EFS bucket CloudFormation stack produce?**

*Where do I find the role ARNs and key ARN once the stack exists? Exact output names, please.*

They're in the stack's outputs. The seven-role CloudFormation template for an Enterprise Frontier Safeguards (EFS) customer-held Amazon S3 bucket defines eleven of them. Four describe the bucket, key and file:

- `BucketName` is the bucket.
- `BucketRegion` is the region of the bucket and key.
- `KeyArn` is the KMS key that encrypts the bucket.
- `TemplateVersion` is the file's version, with the value `"2"`.

The other seven give one ARN per IAM role: `IngestRoleArn`, `ReadRoleArn`, `MaintenanceRoleArn`, `MediaErasureRoleArn`, `VerifyRoleArn`, `TranscriptsRoleArn` and `ReviewRoleArn`. Deploy only the file from the **Connect storage** dialog box, since Anthropic's published copy is for review only.